**Retrieve a Memory Store on Amazon Bedrock: complete curl command**

Retrieve a Memory Store is the beta Amazon Bedrock endpoint that returns one Managed Agents memory store, a named container for agent memories. The full curl command combines the regional URL, the `anthropic-version` and `anthropic-beta` headers, and AWS SigV4 signing with an access key, a secret key and a session token.

```bash
curl https://bedrock.$AWS_REGION.amazonaws.com/anthropic/v1/memory_stores/$MEMORY_STORE_ID \
    -H 'anthropic-version: 2026-10-21' \
    -H 'anthropic-beta: managed-agents-2026-04-01' \
    --aws-sigv4 "aws:amz:$AWS_REGION:bedrock" \
    --user "$AWS_ACCESS_KEY_ID:$AWS_SECRET_ACCESS_KEY" \
    -H "x-amz-security-token: $AWS_SESSION_TOKEN"
```